**Two things keep tripping up my Claude desktop agent: a panel that ignores scrolling and a grid where it can't pick a single cell. Known fixes?**

Both are known limitations of the computer use tool, and each has a workaround.

For the panel, fall back to the keyboard. The scroll action takes a direction (up, down, left, or right) and an amount, but it doesn't take effect in some applications; keys such as Page Down can help there.

For a spreadsheet grid, rely on the fine-grained mouse actions `left_mouse_down` and `left_mouse_up`, together with modifier-key combinations, to select individual cells. Even so, complex spreadsheet operations might need multiple attempts.